A Claude-powered code-review bot shows a cluster of eval failures with no review text at all. The logs for those cases contain an expired credential, two timeouts and a sandbox that never finished setting up.

Editing the prompt cannot help here. When an eval loop stalls, the `/claude-api hillclimb` workflow files such cases under harness / infra. The harness is the machinery that runs the eval, and the tell is that a case errored before the model produced any scorable output. Typical causes are an auth failure, a timeout, a rate limit or an environment setup problem.

The developer should repair the harness. Until that is done, errored cases are excluded from the score's denominator. If 10 of 100 cases errored and 72 passed, the score is computed as 72 out of 90.